**Learning why an organization policy won't load in Claude Code**

To see the reason Claude Code failed to load your organization's policy, read the `Organization policy` line in the output of `claude doctor`. That check is for a problem that persists. Before reaching for it, get the network working, restart Claude Code when the error asks for a restart, and try `/remote-control` or your original command again. These steps address the Remote Control error "Couldn't verify your organization's policy for remote control", which blocks connecting a phone or browser to the local session.